Reading the wrong number from a token count can make a conversation look smaller than the history an application actually stores. When a Claude API token counting request enables context editing, the beta feature (`context-management-2025-06-27`) that clears old tool results or thinking blocks, the response holds two sizes. The outer one, `input_tokens`, already has the edits applied. Anyone who wants the size of the prompt before any clearing occurred has to read the nested field, `context_management.original_input_tokens`.